An engineering manager has two worries: any developer could loosen the AI coding tool's restrictions on their own machine, and her reviewers can't keep pace with the new code. Anthropic's "The enterprise guide to securing coding agents," dated November 23, 2026, turns both into vendor questions. For "Can policy be locked centrally?", the good answer is managed settings with hard-deny rules a local user can't override, because these set minimum standards that individuals can't undo. Per-developer config files and an honor-system policy doc count as weak. For "Is the code the agent writes secure?", the guide warns that vulnerabilities can ship unless checks scale with code volume. It favors automated security review with a person approving high-risk changes, and it rates "The model is trained to write secure code" as a weak answer.